**Q: I admin our Team org and can't find a toggle for MCP events in Claude Code. Where is it hiding?**

MCP events aren't available on Team, so this isn't a matter of a missing admin approval. In Claude Code, MCP events are available only on the Pro, Max, and Ultra plans. Team and Enterprise both lack them.

The mix-up is easy to make because another MCP feature behaves differently. Skills from MCP servers are Admin-enabled on Team and Enterprise, meaning off until an organization admin turns them on, whereas MCP events are simply unavailable on those two plans. MCP servers themselves work in Claude Code on every provider. The plan rules here apply when users sign in with a claude.ai account.